**Connecting a Claude commerce agent to Snowflake, Stripe or Slack**

Snowflake, BigQuery, Databricks and Amplitude for analytics; Stripe, Square, PayPal and QuickBooks for finance; Slack, Google Drive and Gmail for delivery: wherever an official connector like these serves as the source of record, a deployment should integrate against it. None of them comes bundled, however. Both agents in Anthropic's Claude Commerce Agents reach business systems by way of their backend interfaces, and the commerce-agents repository ships zero MCP connectors.